**An update that complains about the wrong scope**

A backend developer installed a formatter plugin for one repository only. On her laptop, running the update just works. On an older build machine, the same command fails with `Plugin "formatter" is not installed at scope user`.

The difference is the Claude Code version. A scope is the level at which a plugin is installed. When `claude plugin update` runs without `--scope`, current versions pick the most specific scope where the plugin is installed for the current project, checking local, then project, then user, then managed. Before v2.1.281, the command assumed `user`, so a plugin installed only at project or local scope could not be found.

On the older machine she names the scope herself:

```bash
claude plugin update formatter@my-marketplace --scope project
```

From v2.1.281 on, the flag can be left off.